**Restricting domains and filtering web results for Claude**

Limiting Claude's web access by domain is possible from a Google Cloud project through web domain restrictions, and dynamic filtering works with the web search tool and the web fetch tool alike. Neither web tool is labeled beta. The same goes for custom tools (with async tools), tool search, memory, browser use, computer use, code execution, text editor and bash. The advisor tool is the one among these tools with beta status on Claude Models on Google Cloud (Anthropic managed), the Anthropic-run Claude API.